**What should I have ready before reporting a bug or a bad MCP result via `tres-request-skill-update`?**

For a bug report, the TRES Finance plugin's `tres-request-skill-update` feedback skill has Claude ask what exactly happened, what you expected instead, what you were doing at the time (the steps to reproduce), and what the error message said if one appeared. It also asks for a specific example, such as a transaction hash, a wallet address or the input you used.

MCP or data issues, meaning the TRES MCP returned wrong data, lacked fields or behaved unexpectedly, get a different set. Claude asks which MCP tool or query was involved, what data came back and what was wrong with it, what you expected the data to look like, and which query or identifiers you used.